Credit card and invoicing are the payment options for the Claude API. Whichever one applies to an account, payments are in USD, and Anthropic bases the bill on actual monthly usage. Invoicing is something enterprise customers can arrange, while standard accounts can pay with major credit cards. Usage tracking is available in the Claude Console at platform.claude.com.